**Briefing: the GIS Cloud plugin for Claude**

**What it is.** GIS Cloud is a plugin offered in the Claude marketplace. Its headline reads: "Run your entire GIS workflow in plain language: maps, data, analysis, field apps, and reports". GIS means geographic information system, software for mapping and analyzing location data.

**How the vendor positions it.** In its listing, GIS Cloud calls the product an AI-native, cloud GIS platform. The stated alternative to clicking through a desktop GIS is to describe the goal and let Claude carry it out. The reach claimed for this is the user's entire GIS Cloud account, and the span claimed is the full lifecycle: field data capture at the start, followed by maps, analysis, apps and reports.

**How changes are controlled.** Claude acts through the GIS Cloud MCP server, the component that provides its tools. The listing describes three controls on that server:

- A propose-confirm model applies, so no write goes ahead without the user's approval.
- Destructive actions are clearly flagged.
- Access uses OAuth authorization that is scoped to the account.

Breadth and control are linked here. Claude can work across a whole account, and the approval step covers every write made there.

**Certification and reach.** The listing states that GIS Cloud is ISO 27001 certified. It also states that the company serves organizations in 60+ countries.

**Attribution.** The positioning, the controls, the certification and the country count above are all statements made in GIS Cloud's own Claude marketplace listing.